**Dropping the token-renewal cron job**

A scheduled job at an incident-response startup renews every customer's Slack token before it lapses. The developer would like to delete it.

In Claude Managed Agents (beta, header `managed-agents-2026-04-01`), the `mcp_oauth` vault credential serves MCP servers that use OAuth 2.0. Supply a `refresh` block and Anthropic refreshes the access token for you when it expires. In Python, where `vault` is the customer's credential collection:

```python
credential = client.beta.vaults.credentials.create(
    vault_id=vault.id,
    display_name="Alice's Slack",
    auth={
        "type": "mcp_oauth",
        "mcp_server_url": "https://mcp.slack.com/mcp",
        "access_token": "xoxp-...",
        "expires_at": "2099-12-31T23:59:59Z",
        "refresh": {
            "token_endpoint": "https://slack.com/api/oauth.v2.user.access",
            "client_id": "1234567890.0987654321",
            "scope": "channels:read chat:write",
            "refresh_token": "xoxe-1-...",
            "token_endpoint_auth": {
                "type": "client_secret_post",
                "client_secret": "abc123...",
            },
        },
    },
)
```

`refresh.token_endpoint` must be the endpoint of the OAuth flow that issued the refresh token, and it can't be changed after creation.